**Getting just the words for the screen**

Fatima teaches at a language school and is coding a small timetable assistant. After Claude checks the schedule through her tool, she wants to show students the answer alone. Printing `response.content` whole gives her the blocks of the response, not clean sentences.

In an agent loop on the Claude API, where code keeps calling Claude and running the tools it requests, the stop reason `end_turn` means Claude is done. The final answer is read by iterating over `response.content` and taking `block.text` from every block whose `type` is `"text"`. After that the loop breaks. In the Anthropic Python SDK:

```python
if response.stop_reason == "end_turn":
    for block in response.content:
        if block.type == "text":
            print(block.text)
    break
```

The loop still needs a `tool_use` branch and a last branch that breaks on anything else, such as `max_tokens`.